**WebSearch and an overloaded API**

WebSearch, Claude Code's built-in tool for querying Anthropic's web search backend, has retry handling for overload. When the search request hits an overloaded API, Claude Code retries it with backoff, which means it waits between attempts. Retrying doesn't guarantee success: a WebSearch call that still fails afterward returns an error result.